**Getting more actionable financial analysis from Claude**

More detail, clearer structure and conclusions that can be acted on were the differences seen when Claude analyzed financial material under one prompting change. Without a specific role, its analysis fell short of that standard. The change was assigning Claude a role in the system prompt, known as a role-based system prompt. This result was reported in the Claude documentation of the period, which Anthropic's July 2, 2024 Claude Cookbook guide on retrieval augmented generation took as its knowledge base.